**Q: Suppose we start with an Azure-hosted Claude deployment in Microsoft Foundry and later need Anthropic hosting. Could we get stuck having to change models?**

No. Each Claude model that Foundry offers as Hosted on Azure also comes as Hosted on Anthropic. Eight models have both options:

- Opus: `claude-opus-5-5`, `claude-opus-5`, `claude-opus-4-8`
- Sonnet: `claude-sonnet-5-6`, `claude-sonnet-5-5`, `claude-sonnet-5`
- Haiku: `claude-haiku-5-5`, `claude-haiku-4-5`

To switch, create a new deployment of the model's other hosting version, pass the new deployment name in `model`, and delete the old deployment once traffic has moved. The opposite direction isn't guaranteed: a model outside those eight, such as Claude Opus 5.6, runs only on Anthropic's infrastructure and has no Azure-hosted version to move to.